**Late result and Claude's last response: the cases**

A late result is a `tool_result` block sent for an async tool call on the Claude Messages API after its first answer with `status: "running"`. Claude's most recent response determines what accompanies it:

- The response called tools: add the late result to the message that answers those calls.
- The response ended the turn and wasn't empty: the late result may be the entire `user` message.

Separate rules cover an empty response, and also a response with a server tool call or an MCP connector call that has no result yet.